# `--relogin`

`--relogin` tells the MCP Inspector CLI to delete the stored OAuth for the given server URL before connecting. It also revokes the grant at the authorization server, unless you add `--no-revoke` to skip that step. The flag applies only to MCP servers reached over HTTP or SSE.

```bash
mcp-inspector --cli --transport http --server-url https://api.example/mcp \
  --relogin --method tools/list
```